A gardening advice app lets Claude look things up online, and its maker would like answers drawn from a handful of horticulture sites she trusts. So far she has only asked for that in the prompt. She also wants to cap how many lookups occur.

Claude for Foundation Models, the beta Swift package for Apple's Foundation Models framework on the OS 27 betas, provides settings for both. Its `.webSearch` and `.webFetch` server tools, which run on Anthropic's infrastructure, each accept an optional `domains` filter and an optional `maxUses`. The filter takes one of two forms: `.allowing([...])` lists the permitted domains, and `.blocking([...])` lists the excluded ones. Her trusted sites call for `.allowing`, while an app that merely avoids a few sites would use `.blocking`.

The usage cap is set where the tool is declared:

```swift
ClaudeLanguageModel(name: .sonnet5, auth: auth, serverTools: [.webSearch(maxUses: 5)])
```